**Add to Slack: reinstalling Claude Tag in a single workspace**

**Add to Slack**, on the Claude for Slack page at https://claude.com/claude-for-slack, starts a reinstall of the Claude app (Claude Tag) in one Slack workspace. A Slack workspace admin opens the page, selects **Add to Slack**, and approves the consent screen that Slack shows. Slack may display **Unapproved permissions requested** instead of finishing the install, in which case the reinstall has not completed. The existing app should stay installed throughout, because uninstalling it deletes the workspace's Claude data.